**A tunnel object in the List Tunnels example response**

The example response of `GET /v1/organizations/tunnels`, the deprecated Anthropic Admin API endpoint for listing MCP tunnels, shows a tunnel object with seven fields: `id`, `archived_at`, `created_at`, `display_name`, `domain`, `type` and `workspace_id`.

```json
{
  "id": "tnl_01Hx9Kp2RtQvMn3sWbYdLcF8",
  "archived_at": "2024-11-01T23:59:27.427722Z",
  "created_at": "2024-10-30T23:58:27.427722Z",
  "display_name": "Production",
  "domain": "a1b2c3d4.tunnel.anthropic.com",
  "type": "tunnel",
  "workspace_id": "wrkspc_01AbCdEfGhJkLmNpQrStUvWx"
}
```

Such objects appear inside the response's `data` array. The endpoint will be removed after a migration window and is superseded by `/v1/tunnels` on the Claude API.